**What decides whether a Claude Academy enrollment belongs to our organization? I figured anything an employee ever took would be listed.**

The Admin API's list is narrower: it covers current members only, and only their enrollments that count toward your organization. Whichever of two events came first settles where an enrollment counts.

If the member enrolled on Claude Academy first, it counts toward the organization or personal account that they were signed in to at that moment.

If they first brought the course over from Skilljar, the former course site, it counts toward the organization or personal account that they were signed in to when they first brought courses over. When any of those courses counts toward your organization, courses arriving from Skilljar later can too.